Last week Amara, a QA analyst, added her team's plugin catalog to Claude Code, and the add succeeded. Today she types `/plugin install test-gen@qa-tool` from memory and gets `Marketplace "qa-tool" not found`. She is about to message the catalog's maintainer.

Claude Code calls such a catalog a marketplace, and this message means it has no marketplace by the name in the command. When the marketplace is already added, the thing to check is the spelling. In her session she runs:

```text
/plugin marketplace list
```

She compares the name after `@` in her install line with the output. The list shows `qa-tools`, with a final "s", so she corrects the command to `/plugin install test-gen@qa-tools` and runs it again.